**Q: I'm the admin, and I've been emailing install instructions for our plugin bundle to the whole company. Is there a way to roll it out centrally instead?**

There is. In Claude Code, an administrator deploys a bundle to everyone in an organization by adding it to `enabledPlugins` in managed settings.

A bundle is a plugin whose manifest holds a `name` and a `dependencies` array listing the plugins you want grouped together, such as a `backend-standard` plugin published in an internal marketplace. Publishing the bundle lets individuals get the set with one `claude plugin install`, while the `enabledPlugins` entry in managed settings is the step that deploys it across the organization.